**Seeing which certificates an MCP tunnel has**

An administrator who wants to see the certificates registered on one MCP tunnel may come across an older route in Anthropic's Admin API. That route is `GET /v1/organizations/tunnels/{tunnel_id}/certificates`, a beta endpoint named List Tunnel Certificates. It does this job, but it carries a deprecation notice: `/v1/tunnels` on the Claude API supersedes it, and removal follows the end of a migration window.